Messages API, Claude Agent SDK, Claude Managed Agents: these names mark three ways to build with Claude, and picking one settles a trade-off. One side of the trade-off is the control that the developer retains, and the other is the implementation work handed to Anthropic. The Messages API leaves the most control with the developer, who writes the agent loop and runs the tools and infrastructure. Claude Managed Agents moves the most work to Anthropic, which hosts the agent loop, tool execution, and runtime. The Claude Agent SDK falls between the two.